A Claude Managed Agents configuration tailored for a founder should keep the config shape of the official cookbook or doc it was drawn from. Claude is therefore instructed to edit just the output format, a single sentence of domain context, and the slots for name, company and product. Anthropic's launch-your-agent skill for Claude Code sets out this instruction in `examples-bank.md`, where it is labeled the personalization rule and applies to the seven archetypes offered to founders.